Snowflake's inference API is the means by which Snowflake customers add Claude to their own applications and workflows. The Claude Marketplace listing for Snowflake describes this use under the heading of custom AI applications. It makes two statements about data handling with the API: the customer's data stays in Snowflake, and the customer's existing access controls apply automatically.